Members of an organization's Team or Enterprise plan are told early on how access to and control of their data work. The information reaches them during setup of their account under the organization's plan. That setup step, for what Anthropic calls a Claude for Work plan account, is when the details about data access and control are shared with the member.